Three franchise regions of a tutoring-center chain each have a workspace, and the developer runs one query per region, then another to see what the money went to. A single request to the legacy Cost API, available to Claude Console organizations, covers both views:

```bash
curl "https://api.anthropic.com/v1/organizations/cost_report?\
starting_at=2025-01-01T00:00:00Z&\
ending_at=2025-01-31T00:00:00Z&\
group_by[]=workspace_id&\
group_by[]=description" \
  -H "anthropic-version: 2026-10-21" \
  -H "x-api-key: $ANTHROPIC_ADMIN_KEY"
```

The timestamps in `starting_at` and `ending_at` set the period. Because `group_by[]` is written twice, costs are grouped by workspace and by description at the same time. The `anthropic-version` header carries `2026-10-21`, and `x-api-key` carries a Console Admin API key. A key scoped to one region's workspace is no substitute, since keys scoped to a single workspace don't work on this endpoint.